A publishing house already has two approved workspaces writing to its Amazon S3 bucket. When a developer creates a third for a manuscript-summary tool, with the bucket included in the request, it comes back with `grant_required`.

The request is an Admin API Create Workspace call using customer-owned storage, part of Enterprise Frontier Safeguards (EFS, in beta), which keeps Sealed Safety Data in your own bucket. If Anthropic approved only specific workspaces, that approval doesn't cover a new one, and the workspace isn't created.

The next step depends on whether the organization has Legacy Zero Data Retention (ZDR). An organization with Legacy ZDR contacts its Anthropic account team. Any other organization follows three steps:

1. Create the workspace without a bucket.
2. Ask the account team to have it approved.
3. Attach the bucket with `POST /v1/organizations/workspaces/{workspace_id}`, setting `inference_data_privacy.safeguards_storage` to type `external` with the bucket's ID.